Claude's Message Batches API restricts what each request in a batch may contain. Four settings are ruled out: `stream`, `speed`, `fallbacks` and `max_tokens: 0`. Async tools are unavailable too, which means the wait tool and the `status` field on a `tool_result`. These are exceptions to the general rule that most Messages API features, such as vision, tools and caching, work in a batch.